# Which line comes first in teardown

A nightly job has Claude collect standings from amateur football league sites. Its driver's teardown kills the browser on the first line and calls the parent class afterward.

Those two steps should swap places. When a subclass of `BetaAbstractBrowserToolset20260801`, the browser toolset class in beta in the Python and TypeScript SDKs, overrides `close`, the base class's `close` goes first. The reason is that no call should still be using the browser at the moment it closes. The driver then shuts down `backend`, your own browser automation wrapper, after checking that it isn't already closed:

```python
def close(self) -> None:
    super().close()
    if not self.backend.closed:
        self.backend.close()
```

TypeScript follows the same sequence with `await`:

```typescript
override async close(): Promise<void> {
  await super.close();
  if (!this.backend.closed) {
    await this.backend.close();
  }
}
```